The Zoom plugin's Marketplace Publishing & ISV Guide, kept in Anthropic's knowledge-work-plugins GitHub repository, states three requirements for a Zoom Marketplace app in its list of common rejection reasons. The app must handle `app_deauthorized`, the webhook event that arrives when a customer uninstalls it. Its privacy policy must cover Zoom data usage. All of its advertised features must work. Falling short on any one of these is a common cause of rejection, according to the guide.